**When I start a screen share with the Zoom Video SDK for Web, do I pass a video element or a canvas? I've seen both.**

It can be either, and the SDK tells you which. Before sharing, call `isStartShareScreenWithVideoElement()` on `stream`, the media stream from `client.getMediaStream()`. A true result means `startShareScreen()` should get an HTMLVideoElement, and otherwise it should get an HTMLCanvasElement:

```javascript
if (stream.isStartShareScreenWithVideoElement()) {
  // Use HTMLVideoElement
  await stream.startShareScreen(videoElement);
} else {
  // Use HTMLCanvasElement
  await stream.startShareScreen(canvasElement);
}
```